**New to this. In the Claude API's beta `BetaOrganizationRateLimitValue` object, `type` is a name like `requests_per_minute`, correct?**

Correct. The `type` field of `BetaOrganizationRateLimitValue` is a string that names the limiter type, which is the kind of rate limit the object describes. The Claude API's beta organization reference gives two example values for it:

```
requests_per_minute
input_tokens_per_minute_cache_aware
```

These two strings are offered as examples ("for example" is the reference's wording), so they are not presented as a complete list of limiter types. Whichever limiter type appears in `type`, the object's other field, `value`, is a number that holds the configured limit for it. An object whose `type` is `requests_per_minute` therefore carries the configured limit for that limiter in `value`.